Last month a bakery owner published several documents from Claude: a seasonal menu, a staff checklist and a holiday hours notice. The menu now has a wrong price, its heading still says autumn, and the holiday notice is out of date.

Publishing is only part of what the grtwo-docs plugin for Claude handles. It also lets her list her documents, so she can see what she has put out. She can retrieve a document's content by its slug, the short identifier for that document, and read the menu as it currently stands. Updates cover both titles and body text, which takes care of the heading and the price. Documents she no longer needs, like the holiday notice, can be deleted. All of this happens in the conversation, with her grtwo-docs account connected through OAuth and a Pro or Pro Plus subscription.